**Q: I've been poking around the effective spend limits data source in Anthropic's Terraform provider, and I figured every scope variant comes with some ID or string inside it. So what's the ID field on the `organization` one?**

There isn't one listed. In `anthropic_beta_effective_spend_limits`, the schema shows no nested attributes for the `organization` variant, and the same is true of `usage_tier`. This applies under both `items.scope` and `items.source`, so `items.scope.organization`, `items.scope.usage_tier`, `items.source.organization` and `items.source.usage_tier` are all documented without fields.

Your expectation does fit the other five variants. `organization_service`, `rbac_group`, `seat_tier`, `user` and `workspace` each have one read-only string, such as `workspace_id` on the `workspace` variant.